Two kinds of mistake in permission rules got clearer feedback in Claude Code 2.1.260. One is ambiguity in a path: in `Edit(C:\dir\(name)\**)`, the sequence `\(` counts as an escaped parenthesis and not as a path separator, so the settings error was improved to propose an unambiguous way to spell it. The other is trailing text after the closing parenthesis. A rule written that way had been ignored without notice and had never matched anything; 2.1.260 began flagging it as an invalid setting. An example is `Bash(ls) x`.